Searching GitHub for a library to connect his lab's data tools to AI applications, a graduate student named Felix finds several similarly named projects and cannot tell which one is the official code.

The official Model Context Protocol (MCP) SDKs, used to build MCP servers and clients, all live on GitHub under the modelcontextprotocol organization, and each repository is named after its language. For Python, Felix wants this address:

```
https://github.com/modelcontextprotocol/python-sdk
```

The full set of repository names is `typescript-sdk`, `python-sdk`, `csharp-sdk`, `go-sdk`, `rust-sdk`, `ruby-sdk`, `swift-sdk`, `java-sdk`, `php-sdk` and `kotlin-sdk`. Two spellings are worth noting: C# appears as `csharp`, and TypeScript is written out in full. If a labmate prefers Rust, the same pattern gives github.com/modelcontextprotocol/rust-sdk. Checking the organization name in the address tells Felix whether he has one of these official repositories.